**The `line` field in the Claude Models API**

`line` names the model line that a model belongs to in the Claude Models API. Its values are `haiku`, `sonnet`, `opus`, `fable` and `mythos`, and more lines may be added. Several models can share one line: Claude Opus 4.5 and Claude Opus 4.6 both have `opus`. The field is `null` when a model belongs to no line. A line should not be inferred from the model's `id`.